A data analyst counts 34 graded rows in a results folder, yet the evaluation he is looking at lists nineteen tasks, and the numbers seem not to match. The folder belongs to the as-tool example run of the support-desk example in anthropics/single-agent-loop-kit, and the mismatch comes from timing.

That run was made on 2026-10-09 with `KIT_MODEL=claude-opus-5` and had no harness errors. The eval then held seventeen tasks, t01 to t17, and the run is scored on those. The baseline (the system as it started) and v1 (`diagnostics` called as a tool) each ran every task twice, which gives 34 graded rows and 34 traces per variant. The eval has nineteen tasks now because t18 and t19 were added later, out of this run's own check-in.